A lower bill and a finished answer are the two things a developer can gain when moving a refused Claude Messages API request to another model. Imagine that a long explanation stopped halfway with a refusal. The second model may be able to pick up at the stopping point instead of writing from scratch, provided `fallback_has_prefill_claim` is `true`, and the retry is also cheaper. Both benefits come from one value in the refusal, the fallback credit token, which is in beta and needs `fallback-credit-2026-07-01` on both requests.